**What's the PHP call for getting rid of a Claude Managed Agents session I no longer need?**

Pass the session's ID to `delete` on the beta sessions service of the Claude PHP SDK:

```php
$client->beta->sessions->delete($session->id);
```

The ID is the only argument. `$session` is the object returned by `$client->beta->sessions->create(...)`, and if you stored the ID you can pass that string.

Similar-looking methods remove other things, so check the path. `$client->beta->sessions->resources->delete($resource->id, sessionID: $session->id)` detaches a single resource from a session. `$client->beta->environments->delete($environment->id)` deletes an environment, which is possible only when no sessions reference it. To delete the session itself, use `sessions->delete`.